The response validator in an insurance-claims workbench passes every listing of Claude Managed Agents sessions and rejects the listing of agents, reporting a missing field. Its author wrote the schema from a sessions response and marked the go-back cursor as required but nullable.

That field, `prev_page`, is the cursor for the previous page, and it appears only on Managed Agents (beta) endpoints that support backward pagination. Currently the only one is `GET /v1/sessions`. There it is `null` on the first page, because nothing comes before it. On endpoints without backward pagination the key is absent from the response; it is not set to `null`.

The schema should make `prev_page` both optional and nullable. A value can be sent as the `page` query parameter to step back, `null` marks the first page of sessions, and a missing key means the endpoint offers no backward cursor.